**`autoMode.environment` for trusted destinations**

`autoMode.environment` is the Claude Code setting that tells the auto mode classifier which repos, buckets and domains you trust. Auto mode routes tool calls through that classifier, which by default trusts only the working directory and the current repo's configured remotes. When a policy denial blocks a call aimed at a destination you trust, such as a package registry, add that destination to `autoMode.environment`, then ask Claude to retry.